Identifying the exact target of an Anthropic RBAC Role permission depends on which fields accompany it. An organization's UUID is in `organization.organization_id`. A whole connector is named by `connector.connector_id`. A tool needs both `connector_id` and `tool_name` under `connector_tool`, and an OAuth scope needs `connector_id` and `scope` under `connector_scope`. Nothing is nested in `all_connectors`. The public-beta Anthropic Terraform provider places all of these under `items.resource` in its `anthropic_rbac_role_permissions` data source.